A procurement officer is filling in a comparison sheet for mapping platforms that her engineering colleagues want to use with Claude. Two columns are still empty for one vendor: certifications held and how widely the product is used. GIS Cloud's listing in the Claude marketplace supplies both. It states that GIS Cloud is "ISO 27001 certified, serving organizations in 60+ countries." She can enter ISO 27001 in the first column and 60+ countries in the second, noting that both are claims made in GIS Cloud's own listing. GIS Cloud is described there as an AI-native, cloud GIS (geographic information system) platform, and the same passage mentions its propose-confirm model for writes and its account-scoped OAuth access.